**Q: I'm on the free tier. Memory import is a paid-only thing, right?**

It isn't. Claude's memory import, which brings in what another AI provider has stored about you, is available on the Free plan as well as on Pro, Max, Ultra, Team, and Enterprise. You can use it on the web and in Claude Desktop. The exception is Enterprise organizations that use the legacy memory experience, which is the older version of Claude's memory from chats. Imports aren't currently available to those organizations. The feature is experimental and in active development, so Claude may not always incorporate imported memories successfully.